**Q: If I connect our document system to Claude, doesn't it get to see everything in the company? And could it send a contract out for signature without asking me?**

It doesn't get company-wide access just by being connected. In each tool you link through a connector (the feature that gives Claude access to a tool such as iManage or Docusign), Claude works through your own account, so it has the same access you do. Approvals are a separate matter and depend on your permission setting. Depending on that setting, Claude asks for your approval before an action such as sending a document for signature, so check how yours is set before relying on that prompt.